A printing shop manager has just finished a call with a customer whose address appears in capital letters in his notes, and he wants the call recorded against the right person. The `crm-autopilot` skill in Anthropic's small-business plugin looks up Salesforce contacts using `Email` as the search key. Capitalization is no obstacle, since Salesforce email matching is case-insensitive.

If it is unclear which record is meant, the skill shows the manager `FirstName`, `LastName` and `Account.Name` (the company name), so that he can resolve the ambiguity. Once the person is settled, the contact's `Id` is what ties the call to them: it becomes the `WhoId`, the field that names the person on any activity logged against that contact.